A buyer can explore supplier bids without committing to any of them. Opening an option, changing the quantity break shown on a page, or naming the option to talk about next leaves everything unsent and unplaced, with no selection on record. If the comparison is later revised, the previous version can still be recovered and a decision already recorded is left intact. The supplier-quote-request skill in Claude for Manufacturing sums this up as "Looking is not choosing."